**Q: I enabled prompt caching on the Claude API and my first request got *more* expensive. Isn't caching supposed to make every call cheaper?**

Not the first one. That call writes the prompt prefix to the cache and pays a small write premium, while later calls read the unchanged prefix back cheaply. A demo in the Claude Cookbook's cost optimization guide (August 9, 2026) asked two follow-up questions on Opus with a prefix of about 13K tokens. Uncached, the calls cost $0.0659 and $0.0688, for $0.1347 in total. With auto caching (`cache_control={"type": "ephemeral"}` on the request), they cost $0.0822 and $0.0088, for $0.0910 in total, which was 32% cheaper. Your saving will vary, since the price of a cache read differs by model.